For Anthropic to tell the Slack bridge in anthropics/claude-quickstarts that a Managed Agents session has gone idle or terminated, an endpoint has to be registered in the same workspace as the Anthropic credentials in use. In Claude Console, go to Manage → Webhooks, enter the bridge's public URL followed by `/managed-agents/webhook`, and subscribe to two events: `session.status_idled` and `session.status_terminated`. Then copy the `whsec_…` key into `ANTHROPIC_WEBHOOK_SIGNING_KEY`.